At 3 a.m., a weather station's unattended job has Claude export sensor logs from a desktop program. No operator is on shift, so a pause to verify an on-screen instruction would have no one to answer it.

Such pauses can come from the prompt injection classifiers attached to Claude Platform's computer use tool. They automatically scan what the tool returns, including screenshots, and when they spot possible planted instructions they steer the model to check whether the instruction came from the developer. This protection isn't ideal for every use case, and jobs without a human in the loop are one example.

A developer can opt out and have the classifiers turned off by contacting Anthropic support at https://support.claude.com/en/. The export job still calls for the standard precautions: a dedicated virtual machine or container with minimal privileges, no sensitive data, and a domain allowlist.